Some of the team's Claude Code skills load with confusing context, and Priya, a build engineer, wants a debugging log of exactly which shell command ran during loading and in which shell.

A `PreSkillShellCommand` hook (Claude Code v2.1.332 or later) runs before each injected command, a shell command that executes while a skill or command loads. A command hook gets JSON on stdin. Besides the common input fields, which include `permission_mode`, it receives:

- `tool_name`: `Bash` or `PowerShell`
- `tool_input.command`: the shell command as it would run
- `tool_use_id`: the ID of this command
- `command_name`: the skill or command that is loading
- `command_source`: where that skill or command comes from
- `invoked_by`: who or what invoked it

Priya can write these fields to her log, but she shouldn't try to join `tool_use_id` against the transcript, because it names no tool call there.